A hackathon left a small fintech team with a dozen experimental setups for its Claude agents, and a developer is writing a Go cleanup script to remove them for good.

Those setups are Claude Managed Agents environments: configurations, such as cloud networking settings, that a session (one run of an agent) points to through `EnvironmentID`. Removal has one condition. An environment can be deleted only if no sessions reference it. For one that meets the condition, the Anthropic Go SDK has this beta call:

```go
_, err = client.Beta.Environments.Delete(ctx, environment.ID, anthropic.BetaEnvironmentDeleteParams{})
if err != nil {
    panic(err)
}
```

The script should therefore not assume that all twelve are removable. Where sessions still reference an environment, `client.Beta.Environments.Archive` is the alternative, since archiving makes it read-only and lets existing sessions continue.